**Four mistaken assumptions about webhook wake in the Go SDK**

Go developers who wake a self-hosted Claude Managed Agents worker from a `session.status_run_started` webhook have a few assumptions to correct. A work item here is one unit claimed from the environment's queue, and a drain is a pass that empties that queue.

**"A `RunOne` call will claim and run a single item."** Go has no `RunOne` convenience. The code creates a poller, loops over `poller.Next()`, and hands each item to the worker:

```go
worker.HandleItem(ctx, environments.HandleItemOptions{
    WorkID:         item.ID,
    EnvironmentID:  item.EnvironmentID,
    SessionID:      item.Data.ID,
    EnvironmentKey: environmentKey,
    WorkSecret:     item.Secret,
})
```

**"The drain can finish before the HTTP response is written."** A session run lasts longer than the webhook delivery timeout allows. The handler acknowledges the delivery, and the loop runs in a goroutine off `context.Background()`. The process must remain alive until that goroutine completes.

**"All poller options are plain literals."** Three of them use `param` helpers. These are the settings for a webhook-woken worker:

```go
poller := environments.NewWorkPoller(ctx, client, environments.WorkPollerOptions{
    EnvironmentID:      environmentID,
    EnvironmentKey:     environmentKey,
    BlockMs:            param.Null[int64](),
    ReclaimOlderThanMs: param.NewOpt[int64](2000),
    Drain:              true,
    AutoStop:           param.NewOpt(false),
})
```

Non-blocking polling is expressed as an explicit null, `param.Null[int64]()`. The reclaim window is wrapped as `param.NewOpt[int64](2000)`, and auto-stop is disabled with `param.NewOpt(false)`. `Drain` takes a bare `true`.

**"The loop has to check an item's type before handling it."** The item handler skips non-session work items by itself. A test on the item's data type (`work.data.type` in Python and TypeScript terms) adds nothing, and the loop body can consist of the `HandleItem` call alone.